**Before swapping the version of a scheduled agent**

Changing the agent version behind a scheduled deployment calls for a pre-flight step, since an edit can repair one test case while breaking a different one. The step is to run every known-good case in the golden set on the updated agent and compare its grader verdicts with the earlier ones. It applies to each update, whether v2, v3 or later. This is the regression check that the launch-your-agent skill prescribes for Claude Managed Agents.